**Why a tool's own GitHub token isn't used**

A tool in a Claude Tag session may send GitHub a token in `Authorization` and find the request made with the session's Anthropic-managed git access instead. The cause is the GitHub relay of a self-hosted Agent Proxy (public beta), which passes these requests to Anthropic to make. Before relaying, it strips `Authorization`, `Proxy-Authorization`, and any headers you configured for removal. Query strings and bodies keep their values, so a token in the query string goes to Anthropic, together with cookies, the request body, and GitHub's response.